Sort order in Anthropic's Compliance API is a property of each endpoint. Activities are newest first, as are local and remote sessions. Chats and chat messages are oldest first. Session messages are oldest first by default. The organization, project, user, role, and group endpoints each have an endpoint-specific order. A cursor parameter such as `after_id` picks the page direction only, and the endpoint's sort order determines which way in time that page moves.